# Store `prefix_mismatch_behavior` with the conversation record

`prefix_mismatch_behavior` is not retained by the Claude API between requests. Its value `"drop_block"`, which drops thinking blocks invalidated by a change to earlier content, has to appear on each later request of an affected conversation, together with the beta header `thinking-binding-controls-2026-08-01`:

```json
{"thinking": {"type": "adaptive", "block_binding": {"prefix_mismatch_behavior": "drop_block"}}}
```

A code fix leaves already saved conversations holding the change, so keep the setting next to each saved conversation.